A coding assistant that shows Claude Fable 5.2's reply on screen as it is written exposes the model's output rate directly to the user. Streamed responses like this are where a rise in output tokens per second (OTPS) is most visible. On Claude Platform, the way to get that rise, up to 2.5x over standard speed at a premium price, is fast mode, which works together with streaming messages. In the Messages API the developer sets `speed: "fast"`. The pause before the first token is not the part that fast mode shortens.